**Attaching to a background session in Claude Code's agent view**

Agent view, opened with `claude agents`, is a Claude Code screen in research preview that lists background sessions, one per row. A background session is a full Claude Code conversation that keeps running without a terminal attached. Attaching means entering one of those conversations directly.

To attach, select a row and press `Enter` or `→`. The list disappears and the full interactive session takes its place. Claude opens with a short recap of what happened while you were away.

An attached session supports commands, keyboard shortcuts and features, with some exceptions. A `/ship` or `/steward` watch doesn't start in a background session. On Linux, a background session doesn't offer the `/desktop` command.

The display may differ from what you configured. An attached session always renders in fullscreen mode, whatever your `tui` setting says, because a background session has no terminal scrollback to append to. As with any fullscreen application, your terminal's native scroll and tmux copy mode show only the current viewport. To read earlier output, use `PgUp`, `PgDn` or the mouse wheel, or press `Ctrl+O` for transcript mode.

When you've finished, press `←` on an empty prompt or run `/exit`. Either one detaches and takes you to agent view. That destination is the same whether you entered the session from a row in agent view or from your shell:

```bash
claude attach <id>
```